**One call instead of two steps**

Tomás builds internal tools at a logistics firm. He planned a two-step routine for members who ask for more Claude spending room: first change the person's cap, then mark their ask as handled. He worried that one step might succeed while the other failed.

The Claude API's beta Approve Spend Limit Increase Request endpoint covers both steps. A POST to `/v1/organizations/spend_limit_increase_requests/{spend_limit_increase_request_id}/approve` writes a per-user spend limit at the `amount` in the body for the member who submitted the request, and it transitions that request to `approved`. A per-user spend limit is a cap on metered spend for that one member. With the body `{"amount": "50000"}` in a USD organization, the requester's limit becomes $500.00 and the pending request becomes an approved one.